The cold-start interview of the ip-legal plugin, in Anthropic's claude-for-legal repository, can be paused. When the user says "pause", "stop" or "let me come back to this", the skill has Claude write a partial configuration to `~/.claude/plugins/config/claude-for-legal/ip-legal/CLAUDE.md`. A comment goes at the top of that file:

```
<!-- SETUP PAUSED AT: [section name] — run /ip-legal:cold-start-interview to resume -->
```

Fields not yet answered receive `[PENDING]` markers, which are distinct from the `[PLACEHOLDER]` markers.